**Anthropic's fixed outbound ranges and MCP servers**

`160.79.104.0/21` and `153.61.208.0/20` are the fixed outbound ranges from which Anthropic sends requests to customer systems, tool calls to an MCP server among them. When a firewall or IP allowlist in front of the MCP server restricts connections from Anthropic services, both ranges should be allowed. Every Anthropic customer's traffic shares them, so the server needs some form of access control beyond the allowlist.